**Q: In plan mode I'd rather be asked about shell commands myself than have a classifier judge them. Possible?**

It is. The Claude Code setting `useAutoModeDuringPlan` lets the auto mode classifier review shell commands while you're in plan mode. Setting it to `false` gives you prompts instead:

```json
{
  "useAutoModeDuringPlan": false
}
```

Put the key in your user settings (`~/.claude/settings.json`), the local file (`.claude/settings.local.json`), or the managed settings your organization deploys. It is not a project-scope key, so `.claude/settings.json` is the wrong place for it. If you want this for a particular repository, the local file is the one to use.